**Q: I'm about to create a Compliance Access Key for a job that reads effective organization settings. What scope should I pick, and can I aim the job at our top-level organization to get everything in one call?**

Pick `read:compliance_org_data`. The Compliance API's effective organization settings endpoint requires that scope and answers 403 Forbidden to any key that lacks it.

One call at the top level will not work. The organization in the path has to be one of the organizations linked under your parent, and the parent organization itself is not a valid target. Have the job list the organizations with `GET /v1/compliance/organizations`, then request `/v1/compliance/organizations/{org_uuid}/settings` once for each linked organization's `uuid`. A key that covers the parent organization reaches every linked organization underneath it.